**Decision guide: three situations in the `returns` skill**

The single-loop version of the support desk example in Anthropic's GitHub repository anthropics/single-agent-loop-kit has a `returns` skill, a file of instructions for an agent serving customers of the made-up company Tamberwick Home. Three of its instructions tell the agent how to respond to what a customer says.

**Has the customer tied the return to something else?** A request such as "send it back if my other order is late" carries a condition. The agent should use the right tool to answer that question before anything else, and then act according to the result.

**Has the customer hinted at why?** If so, the agent selects the nearest match among `too_small`, `too_large`, `changed_mind`, `defective` and `other`, working from the customer's earlier words. Asking for a reason is reserved for the case where the customer gave no hint.

**Is the customer asking for an exception?** There are none to give. The agent should say plainly that it can't make one and name the rule that applies. The skill lists the fictional company's sample policy for exactly this kind of explanation: items can be returned within 30 days of delivery, final sale items cannot be returned, and an order that has not been delivered cannot be returned yet. A customer hoping to return a final sale item would hear that no exception is possible and that the final sale rule is the reason. Checking an order against the policy is the job of the `start_return` tool, while the written list lets the agent explain the outcome.